**Q: When my Zoom Meeting SDK app on Windows asks for local recording permission, I assume a refusal and a timeout come back as different results. Is that so?**

Yes. The Zoom plugin's Windows local-recording guide, in Anthropic's knowledge-work-plugins repository, lists four values for the `RequestLocalRecordingStatus` enum, which describes the outcome of a permission request. `LocalRecordingRequestStatus_Granted` means the request was approved, `LocalRecordingRequestStatus_Denied` means it was denied, and `LocalRecordingRequestStatus_Timeout` means it timed out. The fourth, `LocalRecordingRequestStatus_None`, stands for no status. The result of `RequestLocalRecordingPrivilege()` arrives in the listener's `onLocalRecordingPrivilegeRequestStatus` callback.

```cpp
enum RequestLocalRecordingStatus {
    LocalRecordingRequestStatus_Granted,   // Request approved
    LocalRecordingRequestStatus_Denied,    // Request denied
    LocalRecordingRequestStatus_Timeout,   // Request timed out
    LocalRecordingRequestStatus_None       // No status
};
```